**Q: Building a dashboard with a "load more" button for Claude Message Batches. Anthropic Python SDK. Which methods step through pages by hand?**

The page object that a `list()` call returns offers three methods for manual control: `has_next_page()`, `get_next_page()` and `next_page_info()`. A "load more" handler can show the current page, then fetch another only if one exists:

```python
first_page = client.messages.batches.list(limit=20)
for batch in first_page.data:
    print(batch.id, batch.processing_status)

if first_page.has_next_page():
    second_page = first_page.get_next_page()
```

The third method is called the same way, as `first_page.next_page_info()`. Note that the loop runs over `first_page.data`, the current page's items. Looping over `first_page` itself would auto-paginate across all pages, which suits a full export but defeats a button that loads one page per click.